**Writing error handling for the Claude API's beta IP allowlist replace call. What extra fields come in `details` for the changes-disabled, busy and version-mismatch errors?**

None. For these three errors from `POST /v1/organizations/ip_allowlist`, the `details` object holds a single field, `error_code`, which repeats the code. Each error has its own type:

- `ip_allowlist_changes_disabled` uses `BetaIPAllowlistChangesDisabledErrorDetails`.
- `ip_allowlist_busy` uses `BetaIPAllowlistBusyErrorDetails`.
- `ip_allowlist_version_mismatch` uses `BetaIPAllowlistVersionMismatchErrorDetails`.

So `BetaIPAllowlistBusyErrorDetails`, for instance, contains just `error_code: "ip_allowlist_busy"`. Some other IP allowlist errors do carry more: the details for `ip_allowlist_would_lock_out` include `current_ip`, the address the request came from.